An answer could be reworded or longer than the reference and still pass, provided that it kept the same substance. A contradiction or a missing critical point made it fail. For example, an answer about Claude for Sheets passed although it broke the process into more steps, while an answer about images failed for omitting base64 encoding. This was how the Claude 3.5 Sonnet judge graded in the recorded end-to-end evaluation of the Claude Cookbook's retrieval augmented generation (RAG) guide, published July 2, 2024.